Whether Claude clears function results is one example of how context can be managed across multiple requests, and a request in a Message Batch can configure this in its `params`. The configuration is optional, and it cannot be combined with the `compaction` parameter, which is used for summarizing a conversation. On the Claude API's beta `POST /v1/messages/batches` endpoint, it is supplied through `context_management`.